Interviews in an oral-history archive are transcribed as speaker turns, full of interruptions and unfinished thoughts. The developer of its question-answering tool wants each reference to land on one complete turn, so that a listener sees who spoke and everything said in that turn.

The Claude API's citations feature chunks plain text and PDF documents into sentences by default, and chunks set the smallest unit that can be cited. When content such as transcripts or bullet points calls for more control over that granularity, send a custom content document instead. The developer supplies the content blocks, here one per speaker turn, and the API uses them as they are with no further chunking.

Set `citations.enabled=true` on the document. Citations then give a 0-indexed content block index range into the original list, which the tool maps back to turns.